Two 10-minute blocks, one on the portfolio's performance and positioning and one on planning opportunities, sit in the middle of the client review suggested by Anthropic's `/pre-meeting` skill. Before them come 5 minutes of welcome and life updates and 5 minutes of markets in plain English. After them come 5 minutes of open discussion items and 5 minutes on action items and the next meeting. This six-item, 30–45 minute plan is the Proposed Agenda in the Claude for Financial Advisors pre-meeting template.